`postSmsMessage` is the operation ID for sending an SMS message through the Zoom Phone API. It maps to `POST /phone/sms/messages`, summarized as "Post SMS message" in the Phone reference of the partner-built Zoom plugin in anthropics/knowledge-work-plugins. The SMS tag groups seven operations, and `postSmsMessage` is the only one among them whose method is not `GET`.

```
POST /phone/sms/messages   postSmsMessage
```